**Six columns for the line number**

Line 10 of a stored file is sent as four spaces, `10`, a tab and the text, because the number fills 6 characters, aligned right. Counting begins at 1 rather than 0. Above the numbered lines sits a header naming the file: "Here's the content of {path} with line numbers:". Together these make up the recommended output that a client-side handler returns when the Claude API memory tool's `view` command points at a file.